**Scheme checking in `navigate`, with a parser**

`navigate` in Claude's browser use tool (`browser_toolset_20260801`) should load only `http` and `https` URLs. The Claude API applies no filter to the URLs Claude opens and cannot reject one for you, so your handler answers any other scheme, including `javascript:`, `file:`, `data:`, and `chrome:`, with an error result. Use a URL parser to find the scheme, not a string-prefix match. In Python, after history keywords and scheme-less URLs have been handled:

```python
from urllib.parse import urlsplit

def scheme_allowed(url: str) -> bool:
    return urlsplit(url).scheme in ("http", "https")
```